**`id` as the handle for polling a Message Batch**

`id` is the string that identifies one batch in Claude's Message Batches API, for example `msgbatch_01HkcTjaV5uDC8jWR4ZsDV8d`. Polling, which means checking a batch's status repeatedly until processing has ended, requires it. The value comes from either of two places. The response to the create call includes it, and the list endpoint, which covers all Message Batches in the Workspace, returns it as well. With the Python SDK, it is passed to the retrieve method:

```python
import anthropic

client = anthropic.Anthropic()
message_batch = client.messages.batches.retrieve("msgbatch_01HkcTjaV5uDC8jWR4ZsDV8d")
```